A backend developer at a fitness app company has just applied a Terraform configuration that created a container for agent memories on Amazon Bedrock. Now he wants a session to use it, and he isn't sure which value identifies the store: its name, its ARN or something else.

The value he needs is `id`. On the `anthropic_beta_bedrock_memory_store` resource of the Anthropic Terraform provider, `id` is a read-only string holding the memory store's unique ID, in the form `memstore_...`. It is what is used to attach the store to a session, which happens via `resources[]`.

Being read-only, `id` is something he reads from the resource and does not set in his configuration. The `name` argument is not a unique identifier, since names of memory stores don't have to be unique, while the ID is.